**Session budget in a Claude Managed Agents multiagent session**

The session budget is a single spending cap for a whole multiagent session in Claude Managed Agents (beta, header `managed-agents-2026-04-01`). Such a session has a coordinator agent that delegates to other agents, each running in its own thread, a context-isolated event stream. Every thread draws on the same cap, and per-thread caps do not exist. Pricing is still worked out thread by thread: what a thread consumes is charged at the rates of the model that served it. The budget amount is given in cents, so "500" means $5.